**An end customer just lost EFS approval. What's the order of operations on Bedrock, and who sees their data afterward?**

Change the traffic first and the enrollment second. The steps are the same whether the customer loses approval or chooses to leave Enterprise Frontier Safeguards (EFS).

1. Start sending their requests without a project.
2. Rerun the enrollment command with the opt-in disabled:

```bash
aws bedrock put-trusted-access-program-project-enrollment \
  --program-identifier anthropic-efs \
  --project-identifier "$PROJECT_ID" \
  --opt-in disabled \
  --region us-east-1
```

Once enrollment is off, any request that still names their Amazon Bedrock project can fail with a 400 error, so find every code path that sends the project ID before step 2. As for the data, without EFS it is Amazon that stores and reviews that end customer's retained requests.